On Aiko's mobile app team, a check that belongs on the build server also fires on every laptop, and the developers want it gone from their local sessions.

Conditional hook execution solves this. In "Advanced Hook Use Cases", part of the hook-development skill of the plugin-dev toolkit for Claude Code, the hook script looks at its environment before doing any work:

```bash
#!/bin/bash
# Only run in CI environment
if [ -z "$CI" ]; then
  echo '{"continue": true}' # Skip in non-CI
  exit 0
fi

# Run validation logic in CI
input=$(cat)
# ... validation code ...
```

With `$CI` empty, the script prints `{"continue": true}` and exits 0, so validation happens only in CI. A second example tests `[ "$USER" = "admin" ]` and exits 0, skipping detailed checks for that user while others get full validation. The listed use cases are different behavior in CI versus local development, project-specific validation and user-specific rules.